**The "Assign a seat tier to the organization" check in Claude for Government**

**Assign a seat tier to the organization** is a check on the Claude for Government Readiness page. Left unfinished, it means that no seat tier is available to this organization. A seat tier sets the allowed models and usage limits, and a member needs one to use Claude. Until a tier is available, no member can be given a seat. The organization owner clears the check, or whoever the step names.